**Q: If an axios request times out, there's no HTTP status to look at, so I'd have to check the error code instead. Is that how mcp-builder handles it?**

Yes. `handleApiError`, the function that turns errors into messages in the mcp-builder skill's Node/TypeScript guide (anthropics/skills, for projects already on v1 of `@modelcontextprotocol/sdk`), checks `error.code` when an Axios error has no response:

```typescript
function handleApiError(error: unknown): string {
  if (error instanceof AxiosError) {
    if (error.response) {
      // switch on error.response.status
    } else if (error.code === "ECONNABORTED") {
      return "Error: Request timed out. Please try again.";
    }
  }
  return `Error: Unexpected error occurred: ${error instanceof Error ? error.message : String(error)}`;
}
```

`ECONNABORTED` produces the timeout message. Anything not handled earlier reaches the final line, which uses `error.message` for `Error` instances and `String(error)` for other values.